**Should I just redo the whole tunnel if the sign-in check fails?**

*Claude Enterprise, OAuth-protected MCP server, reached over an MCP tunnel. I entered my credentials and granted access, yet claude.ai never marked the connector as connected. My instinct is to delete things and start over.*

Diagnose it before removing anything. The Claude Enterprise MCP tunnels documentation has sign-in troubleshooting entries, so note the symptom that you saw and find it there. Removal has a cost: once an Owner removes a connector, each member has to connect again. That step is required only in certain cases. For example, values entered under **Tunnel OAuth configuration**, the connector setting that holds the authorization server's URLs, can't be changed later, and correcting one means removing the connector and adding it again.